**Q: I'm assuming each of the four commerce-agents example APIs has its own copy of the session store and routing code. Is that how it's laid out?**

No. In Anthropic's anthropics/commerce-agents repository, the four example APIs (retail, travel, telecom, entertainment) share their host code, which sits in `examples/demo_common/`. Its files divide the work like this:

- `host.py`: the app and middleware
- `sessions.py`: the session store
- `storefront.py`: the storefront routes
- `merchant.py`: the merchant router
- `memory.py`: the memory routes and the fixture seeder
- `*_fixtures.py`: helpers for the mock backends

So the session store you were looking for is a single file, `demo_common/sessions.py`, used by all four APIs. What belongs to one vertical alone, such as its own routes and agent configs, lives in that vertical's `api/` folder.